**Answering `$.store.get` or `$.model.complete` in a mod test**

When a Claude Code mod's hook calls `$.store.get` or `$.model.complete` under `claude plugin test`, no store or model is running, so the test has to supply the answer. To match a reply to the call, drop the `$.` prefix and pass what remains to the test function's `on` argument. The mod's `$.model.complete` is answered by whatever is registered as `model.complete`, and its `$.store.get` by whatever is registered as `store.get`. These registered hooks are the test's stubs.